**Asking what a change touches before measuring it**

What a latency change acts on decides how it gets measured on the Claude API. If it alters what the model reads or writes throughout a task, only the whole eval reveals the effect. Caching, a shorter prompt or a setting on one call shows up when a timing probe runs a single request shape. An effect on the shape of traffic is visible in the logs, and a limit is judged by counting over recorded runs. Of these four measurement routes, the cheapest one able to see the change is used. Timings alone never establish quality, so a win still needs the eval.